Five steps typically take a React Native app through a Zoom Video SDK session. Work begins on the backend, which signs a short-lived Video SDK JWT, a JSON Web Token. The app then initializes the SDK provider and its listeners, and next joins the session using a tokenized config. While the session runs, the app drives helper APIs and keeps its UI state based on events. Finally it leaves the session and cleans up resources. This sequence is the "Typical Flow" in React Native Video Sessions, a use case of the partner-built Zoom plugin in Anthropic's knowledge-work-plugins repository.